**From 13,462 to 2,517 prefix tokens**

A drop of 10,945 input tokens, from 13,462 down to 2,517, was reported for an insurance claims agent in the Claude Cookbook's guide to cost optimization on the Claude API (August 9, 2026). The larger figure included an underwriting manual of roughly 11K tokens written into the system prompt. The smaller figure came from removing that manual from the prompt and letting the agent request individual sections on demand, which costs a tool turn each time a rule is needed. The change that produced the saving was a custom tool named `read_manual`.